For a machine learning reading group on the US West Coast, a developer wants a Python agent that searches just arXiv and the team docs, gets locally relevant results, skips an ad server, and keeps long pages from flooding the context.

A single Claude Managed Agents call (beta header `managed-agents-2026-04-01`) covers all of it through per-tool entries in the toolset's `configs`:

```python
client = Anthropic()

agent = client.beta.agents.create(
    name="Research Agent",
    model="claude-opus-5-6",
    tools=[
        {
            "type": "agent_toolset_20260401",
            "configs": [
                {
                    "name": "web_search",
                    "allowed_domains": ["docs.example.com", "arxiv.org"],
                    "user_location": {
                        "type": "approximate",
                        "country": "US",
                        "timezone": "America/Los_Angeles",
                    },
                },
                {
                    "name": "web_fetch",
                    "blocked_domains": ["ads.example.com"],
                    "max_content_tokens": 50_000,
                },
            ],
        }
    ],
)
```

On `web_search`, `allowed_domains` confines the tool to two sites and `user_location` localizes what it returns. On `web_fetch`, `blocked_domains` shuts out one host and `max_content_tokens` caps the page content placed in the context. The two-site limit belongs to search only, since each tool has its own list.